**Q: We keep our books in MYOB. Can Claude do both my quarterly estimate and my contractor forms from it?**

Only the quarterly estimate. The tax-season-organizer skill in Anthropic's Small Business plugin uses MYOB in quarterly mode only, read-only and on the profit-and-loss side. MYOB gives net profit with a monthly or quarterly breakdown and a prior-year comparison, which is the input the estimate needs.

The skill lists three limits:

- MYOB has no contractor or payee detail, so it has no role in 1099 prep. Claude is told to say so and fall back to PayPal, Stripe or a CSV for the payee list.
- It provides no bank balances.
- It covers three financial years only, the current one and the prior two. Anything older is unavailable.